**Reading a workspace and a channel in one Python script**

A Claude Enterprise admin can print a Slack workspace's Claude Tag instructions and a channel's stored `enabled` setting with two reads. Other organizations can't, as the Claude Tag API is an Enterprise-only beta with the header `experimental-claude-tag-2026-10-21`. The environment variable `ANTHROPIC_API_KEY` carries the Enterprise Admin API key. In the Anthropic Python SDK, the workspace's `slws_` ID goes to `slack_workspaces.retrieve`, and the channel's `slch_` ID goes to `slack_channels.retrieve`.

```python
client = anthropic.Anthropic()

workspace = client.beta.organization.claude_tag.slack_workspaces.retrieve(
    "slws_011CZkZnWa7xPc3uJfZe5LgT"
)
channel = client.beta.organization.claude_tag.slack_channels.retrieve(
    "slch_011CZkZmRt4vNq8sHbYw2KdX"
)

print(workspace.settings.instructions)
print(channel.settings.enabled)
```